The fhir-developer-skill in Anthropic's anthropics/healthcare repository lists FHIR value sets, meaning the fixed enum values a field may take. For Patient.gender it gives four values: `male | female | other | unknown`. For Observation.status it gives eight: `registered | preliminary | final | amended | corrected | cancelled | entered-in-error | unknown`. The skill says an invalid enum value must return `422 Unprocessable Entity`.